A `multiagent_20261001` block sent through `agents.update()` in Claude Managed Agents (beta) is merged level by level into the stored block, provided the agent already has that type. Three rules govern the keys. An omitted key keeps its stored value. A key sent as `null` returns to its default, along with every key nested inside it. Each object in the request must carry its `type`. The update below resets `workflows` to its default, which is enabled, and touches nothing else:

```json
{"multiagent": {"type": "multiagent_20261001", "workflows": null}}
```